**We're on an older Claude Code build. Our `spawn-runner` hook exits almost instantly, yet sessions fail with a hook timeout. How can a finished hook time out?**

That was the behavior before Claude Code v2.1.305 in self-hosted environments (public beta on Team and Enterprise plans). A `spawn-runner` hook, the executable the orchestrator runs to start an on-demand runner, still reached `--hook-timeout` after exiting if a process it had started kept the hook's stdout or stderr open. It appeared in two places. In the **Activity** tab, a failed session's spawn error read `spawn-runner hook timed out after 60000ms`, or showed the hook's last stderr lines. The orchestrator log showed `timed out after 60000ms, sending SIGTERM to process tree`. Redirect the background process's output to a file the hook's user can create:

```bash
your-background-command >> "$HOME/claude-runner.log" 2>&1 &
```